`FederationRuleID`, `OrganizationID`, `ServiceAccountID` and `WorkspaceID` are the `option.FederationOptions` fields that a SPIFFE workload fills in when it uses a token provider with the Anthropic Go SDK. The type lives in `github.com/anthropics/anthropic-sdk-go/v2/option`. In the SPIFFE sample for Claude API federation, each field is read from the environment variable with the corresponding name:

```go
option.FederationOptions{
	FederationRuleID: os.Getenv("ANTHROPIC_FEDERATION_RULE_ID"),
	OrganizationID:   os.Getenv("ANTHROPIC_ORGANIZATION_ID"),
	ServiceAccountID: os.Getenv("ANTHROPIC_SERVICE_ACCOUNT_ID"),
	WorkspaceID:      os.Getenv("ANTHROPIC_WORKSPACE_ID"),
}
```